Millions of vulnerability-asset combinations typically confront a large enterprise at any moment, yet traditional risk scoring rates severity by the vulnerability alone and not by the environment it lives in. An alternative described in a claude.com case study ranks issues by actual business risk. It weighs four things: existing compensating controls, internet exposure, the asset's criticality to the business, and exploitability in the real world. This is how the Claude-based agents from the security startup Cogent handle prioritization.